Twenty papers on sleep and memory are sitting in a psychology researcher's search results, and he cannot tell from titles alone which ones studied adolescents, which used experiments, or what each left unanswered.

The SciSpace plugin for Claude addresses this with an evidence table, which is the list of search results extended with AI-generated columns. The columns can include methods used, population and sample, results, findings, limitations, datasets, research gaps and future research. Once they are added, the studies can be compared side by side.

He first searches for papers, then asks for the columns he needs. One suggested wording from the SciSpace listing in the Claude marketplace is "Add columns for methods, population sample and findings." He could ask for limitations and research gaps as well, and each row still links to the original paper for verification.